Image inspection tools, which let Claude Sonnet 5.5 crop, zoom, or run code on an image, raise its accuracy on dense charts at every effort level. Effort is the setting that governs how much the model thinks, and for charts these tools help more than raising it. In testing, Claude Sonnet 5.5 with tools at `high` effort read charts more accurately than it did without tools at `max` effort, and at a fraction of the cost.